`--check` is the flag under which hillclimb adapter diagnostics become visible in Claude Platform's eval report tooling. The adapter's `load()` returns `warnings` (`string[]`), `errors` (`string[]`) and `trace_stats` (`object[]`) in memory, and `build-report.mjs` prints them to stderr. That is the only place they appear. All three top-level fields are stripped by `build-report.mjs` before it writes `state.json` and `report.html`, since they can carry absolute paths and filesystem error text.